**Q: Python example, please: give Claude a new tool after the first user turn without editing `tools`.**

Send the `inline-tools-2026-09-15` beta header through `client.beta.messages.create`, and append a system message whose `tool_addition` block wraps the tool in a `tool_definition` object:

```python
import anthropic

client = anthropic.Anthropic()

response = client.beta.messages.create(
    model="claude-opus-5-6",
    max_tokens=1024,
    betas=["inline-tools-2026-09-15"],
    tools=[{
        "name": "get_weather",
        "description": "Get the current weather for a location.",
        "input_schema": {
            "type": "object",
            "properties": {"location": {"type": "string"}},
            "required": ["location"],
        },
    }],
    messages=[
        {"role": "user", "content": "How many refunds were issued last week?"},
        {"role": "system", "content": [{
            "type": "tool_addition",
            "tool": {
                "type": "tool_definition",
                "definition": {
                    "name": "db_query",
                    "description": "Run a read-only SQL query against the analytics database.",
                    "input_schema": {
                        "type": "object",
                        "properties": {"sql": {"type": "string"}},
                        "required": ["sql"],
                    },
                },
            },
        }]},
    ],
)
```

From that position onward, `claude-opus-5-6` can call `db_query` with a `tool_use` block, the same way it calls `get_weather`. Keep a non-deferred tool such as `get_weather` in `tools` so that the later definition doesn't change the start of the rendered prompt.